`keep`, when set on a `clear_thinking_20251015` edit, determines how many recent assistant turns hold on to their `thinking` blocks. It accepts two forms. The object `{"type": "thinking_turns", "value": N}` retains the last N turns, and N has to be above 0. The string `"all"` retains every thinking block. This option belongs to thinking block clearing, in the Claude API's context editing beta (header `context-management-2025-06-27`).

```python
{"type": "clear_thinking_20251015", "keep": {"type": "thinking_turns", "value": 3}}
```